**List Users and Get User**

List Users and Get User are two read endpoints in the Claude API's Organization group, and both use the `GET` method. List Users lists the members of the organization. Get User narrows the request to one person: it retrieves a single member of the organization by user ID, which is supplied as the `user_id` segment at the end of the path.

```
GET /v1/organizations/users
GET /v1/organizations/users/{user_id}
```